An aquarium-maintenance company's admin notices a folder that comes and goes. During an agent run, `/mnt/memory/user-preferences` is on the server. After the run it has vanished, and he starts writing a startup hook to put it back.

The hook would break things. The folder belongs to a memory store in a self-hosted Claude Managed Agents environment (beta on the Claude API), and its path is the store's `mount_path`, spelled `mountPath` in Java and PHP and `MountPath` in C# and Go. The worker, the process that serves sessions on his server, manages that directory from start to end. It creates the directory when it claims a session and removes it when it finishes with that session.

If the hook recreated the folder, the worker would find the path occupied and fail its work item. The disappearance is expected, because the store itself holds the lasting copy of every memory.